Builders are part of how Java code works with Claude Managed Agents, a feature that has beta support in Anthropic's SDKs. A Java developer looking for a Managed Agents builder or class can search for names that begin with `BetaManagedAgents`. Access to agents takes two chained method calls, each with parentheses:

```java
client.beta().agents()
```

The SDK that supplies all of this is the Anthropic Java SDK, whose repository is named `anthropic-sdk-java`.